**Q: I've built a notebook I'm fairly proud of and would love to get it into Claude Cookbooks. I've never contributed there. What's the process?**

The CLAUDE.md file in anthropics/claude-cookbooks lays out four steps for adding a new cookbook:

1. Create the notebook in the appropriate directory.
2. Add an entry to `registry.yaml` with the title, description, path, authors and categories.
3. Add author info to `authors.yaml` if you are a new contributor.
4. Run quality checks and submit a PR (pull request).

Since this is your first contribution, step 3 applies to you; the `registry.yaml` entry is needed for every new cookbook. The repository's rule on quality checks is to run `make check` before committing. To avoid duplicated effort, its README asks contributors to review existing issues and pull requests.